Suppose you want Claude to come back to a conversation at a set time, either to prompt you about a call or to recheck something still in progress. In Claude Desktop deployed by an organization with its own model provider, you only need to say so in a Cowork task or project thread, and Claude resumes that same conversation when the time arrives. Claude may also plan such a follow-up for itself, such as confirming that a download completed. The name for this feature is a reminder.